`group_by`, `claude_project_ids` and `tags` are the SDK parameters for project reports in the Usage and Cost Analytics API (beta header `analytics-usage-cost-2026-08-24`). Their `ant` CLI flags are `--group-by`, `--claude-project-id` and `--tags`. The first takes the text that follows `group_by[]=` in a URL, and the second takes project IDs. The third nests each tag key and its values under `claude_project`:

```json
{"claude_project": {"cost_code": ["CC-4410"]}}
```

The SDK and the CLI turn these parameters into the same URL forms that a hand-written request uses.